**Removed interleaving and now `max_tokens` is "too small"**

*We stopped sending the interleaved thinking beta and left the numbers alone. The Claude API now complains that `max_tokens` must be greater than `thinking.budget_tokens`. Why did it never complain before?*

That rule binds extended thinking requests only when interleaving, meaning thinking between tool calls, isn't in effect. Without the `interleaved-thinking-2025-05-14` beta the rule applies to you, and a budget equal to or larger than `max_tokens` returns a 400 `invalid_request_error`. Either raise `max_tokens` or lower the budget until the budget is strictly smaller. These fields satisfy the rule:

```json
{
  "max_tokens": 12000,
  "thinking": {"type": "enabled", "budget_tokens": 9000}
}
```

Matching values still fail, because `max_tokens` has to be greater.